Wen built a Claude API environment with the packages his analytics group likes, but his colleagues say they cannot see it. He has been sending them his settings in chat so that each person can rebuild a copy.

The setting to check is visibility. In the Claude API's beta Update Environment method, `POST /v1/environments/{environment_id}`, the optional `scope` parameter controls who can see the environment. The value `"organization"` makes the environment visible to all accounts, while `"account"` restricts visibility to the owning account only. To share his work, Wen sends this body:

```json
{"scope": "organization"}
```

Should he later want a half-finished experiment kept out of everyone's view, he sends `{"scope": "account"}` for that environment. The `BetaEnvironment` object in the response includes a `scope` field, where he can confirm the value.